**Who applies a suggested patch**

Reviewing a suggested patch and applying it are both the user's job. That holds for any patch or fix suggested by the Claude Security plugin, Anthropic's plugin for Claude Code that, in beta since its Nov 24, 2026 announcement, triages existing findings, analyzes a repository's attack surface, and reviews pull requests in GitHub Actions.